Halfway through wiring up Claude login for a crossword-puzzle subscription, a developer has two `auth.claude.com` paths in his notes and cannot remember which one the server calls and which one the player's browser visits.

He is building a pushed authorization request (PAR), the Sign in with Claude option in which the back end submits the login values directly. The two paths are used in this order:

1. The back end posts the values to `https://auth.claude.com/v1/oauth/par` and reads a `request_uri`, a short-lived reference, from the response.
2. The back end answers the click with a 302 redirect to `https://auth.claude.com/oauth/authorize`, and the query string holds only `client_id` and `request_uri`.

No SDK covers `auth.claude.com`, so both steps are written as plain HTTP. Sign in with Claude is in beta, and its endpoints and parameters can change during that period.